**How to review artifact edit access, artifact views and audit log exports with the Claude API compliance activity feed**

The endpoint `GET /v1/compliance/activities` accepts an `activity_types[]` filter, which cannot be combined with `exclude_activity_types[]`. This request selects four types:

```
GET /v1/compliance/activities?activity_types[]=claude_artifact_sharing_updated&activity_types[]=claude_artifact_viewed&activity_types[]=audit_log_export_started&activity_types[]=audit_log_export_accessed
```

1. Keep paging until `has_more` is `false`. A page can hold fewer than `limit` activities while more remain.

2. To see which groups can edit an artifact, read `write_group_ids` on its `claude_artifact_sharing_updated` activities. The array holds `rbac_group_…` identifiers of admin-managed groups whose members have edit access after the change. It shows the standing grants, as `read_group_ids` does, so a group appears there even if that update did not touch its grant. An empty array means no group holds edit access. Comparing it with `previous_write_group_ids` reveals what actually changed.

3. To see views, read `claude_artifact_viewed`. Each one records that an artifact was viewed and identifies it by `claude_artifact_id`. The version served to the user is in `claude_artifact_version_id`, but only when it is known, so allow for a missing or null value.

4. To follow audit log exports, treat the two export types separately. An `audit_log_export_started` activity means that an export was initiated, and its `from_date` and `to_date`, when present, bound the exported range. An `audit_log_export_accessed` activity means that the resulting file was accessed or downloaded by way of its signed URL.

Each of these four types has an `actor` field that identifies who performed the action.